Before planning to pause a long Claude response on Bedrock and finish it in a second request, check where the workload runs. Amazon Bedrock supports this through the Resumable Messages beta for select models, and so does Amazon Bedrock (bedrock-runtime), through InvokeModel only. Switching from one offering to the other doesn't help in one environment, because both leave it out of the beta: AWS GovCloud.